**`invalid_request_error` covers two Compliance API status codes**

`invalid_request_error` is the `error.type` on both 400 and 409 responses from the Claude Compliance API, so the type alone cannot identify a conflict. A 409 Conflict means the request was well-formed and authorized but clashes with the current state of the resource, such as deleting a classic project that still has chats attached. Error handlers should branch on the HTTP status code: a status of 409 marks the conflict, even though the body's type matches that of a 400.